`error.type` appears on a failed `deployment_run` record in Claude Managed Agents (beta). A `deployment_run` is written for each attempt to trigger a deployment, and it holds `error.type` in place of a created `session_id` when the attempt fails. Example values include:

- `environment_archived_error`
- `agent_archived_error`
- `vault_not_found_error`
- `session_rate_limited_error`

These four are examples, not a complete list.